`api-key` and `x-api-key` are the two HTTP headers that can carry an API key to Claude in Microsoft Foundry, and either one works. Alternatively, provide the key to an Anthropic SDK's Foundry client. Treat the key as a secret: anyone who has it can make requests to Claude through your Foundry resource. Never commit it to version control, and never share it publicly.